Graded outcomes in a Claude API eval include refusals and `schema_enforcement_failed` stops that the application does not recover from. Neither is treated as an error. Both are recorded as their own metric, so that a zero earned by refusing is not summed with a zero earned by lacking the capability. One further rule applies to an unrecovered `schema_enforcement_failed` stop: the partial output it leaves behind is never given a pass.